**How long a pinned `--permission-mode` lasts**

A `--permission-mode` appended in the wrapper script of a Claude Code self-hosted environment (public beta on Team and Enterprise plans) applies only until a client sets a mode for the session. The wrapper is the script the runner starts in place of the Claude Code binary. After a client sets a mode, the appended one no longer applies, even once the session restarts on the runner. claude.ai/code, for instance, sets a mode with the session's first message when its mode dropdown shows Auto or when someone picked a mode there.